When a PNG, JPEG, or other supported file generated by Claude leaves the product, it carries a signed metadata label that signals Claude processed it. The label records provenance in an industry-wide open format defined by the Coalition for Content Provenance and Authenticity, abbreviated C2PA. This signed provenance metadata is called a Content Credential. Because it is file metadata, it can be lost if the file is converted to another format, re-saved, or captured in a screenshot.